`plugin_id` and `version` are the two path parameters of Get Plugin Version, the endpoint in Anthropic's Plugins API for Claude Enterprise organizations that returns one version of a Plugin. Both are strings. `plugin_id` holds the ID of the Plugin, which carries the prefix `plugin_`. `version` holds either a Plugin Version ID, which carries the prefix `pluginver_`, or the literal `latest`, which selects the newest version.

```
GET /v1/organizations/plugins/plugin_01JyHfbRkZvD1gW7oTqXc3Ne/versions/pluginver_01KaZmQpRsTuVwXyZ2b4c6d8
```